Claude Mythos 5.2, Claude Mythos 5.1 and Claude Mythos 5 are marked as limited availability in Message Batches API pricing. They are available only to organizations that have been verified through Anthropic's verification programs, of which the Cyber Verification Program is one example. An organization requests access by applying to whichever program covers its use case.